**Q: I'm new to this API and the names blur together. Which type tells me what one person did with Office Agent on a particular day?**

The type you want is `BetaAnalyticsOfficeMetrics`. In the Claude platform's beta organization Analytics API, that object holds Office Agent activity metrics for a single user on a given day, broken out by Office product. Its companion, `BetaAnalyticsOfficeProductMetrics`, holds a single user's Office Agent metrics for a given day within just one Office product. The word `Product` in the second name marks the difference: the first object covers the breakdown across Office products, and the second describes activity inside one of them.